**Q: Our second identity provider is connected to Claude. How do its groups turn into roles?**

Mapping happens in each child organization. In that organization's admin settings, under **User provisioning**, choose SCIM directory sync or just-in-time (JIT) provisioning and turn on **Enable group mappings**. Then select + on a role, assign a group, and choose the identity provider that the group belongs to. Repeat this for every child organization. Seat-tier mappings work the same way, but they are available for Claude Enterprise organizations only. Working with more than one identity provider is in beta for parent organizations enrolled in centralized management, on Enterprise plans and Claude Platform.